**I'm adding a beta feature to my TypeScript agent, which already sends running tool results. What are the types called on the beta side?**

When a program that uses async tools on the Claude Messages API calls `client.beta.messages.create`, the Claude TypeScript SDK types sit under `Anthropic.Beta` and carry a `Beta` prefix:

- Tools: `Anthropic.Beta.BetaToolUnion`
- Messages: `Anthropic.Beta.BetaMessageParam`
- Tool results: `Anthropic.Beta.BetaToolResultBlockParam`
- Response content: `Anthropic.Beta.BetaContentBlock`

So an `Anthropic.ToolResultBlockParam` becomes an `Anthropic.Beta.BetaToolResultBlockParam`, and it still accepts `status: "running"` for a slow call whose outcome comes later. The wait tool is present in the beta types as well. Send the beta header of the feature that you're adding; async tools have no header of their own.